**Decision guide: when the root-cause-capa skill raises the supplier-caused flag**

The `root-cause-capa` skill belongs to Claude for Manufacturing, a plugin in Anthropic's anthropics/claude-plugins-official repository. It investigates a nonconformance and ranks candidate causes. One of its outputs is the supplier-caused flag, a record saying that a vendor's material is behind the defect. The flag follows the contract in `shared/contracts/supplier-caused-flag.md` and triggers the plugin's Chain 5, the sourcing action. The skill's instructions settle three questions about it.

**Does the leading candidate point at purchased material?** If it does, and it leads alone, Claude is instructed to emit the flag. If the material candidate shares first place with another, Claude is to state the tie, name the cheapest test that would separate the candidates, and hold the flag until that test has run. The reasoning given is that a supplier claim is commercially serious, and "a tie is not a lead."

**What must the flag contain?** The contract demands `evidence_against` and `competing_candidates` even for a confident determination, so that no supplier is accused on half the picture. Claude also stamps `determination_made_at` and explains it in one line: "determination_made_at is the middle timestamp of Chain 5's escape-to-RFQ metric; it cannot be reconstructed afterwards." That stamp splits investigation time from the sourcing handoff. Without it, the two merge into a single number.

**Who must sign off before sourcing begins?** A human owner must. The determination says a vendor caused a defect and starts a search for an alternate source, which makes it a commercially significant claim. The flag therefore has its own `approval_state`, and the `supplier-quote-request` skill blocks on any flag that is not approved.